A bakery owner has written five short announcements for the week, each a headline with a sentence under it, and she wants them played one after another as a single video file on the screen behind her counter. She does not want to learn editing software.

Video Generator, a plugin made by MegaScenes and listed in the Claude marketplace, is built for this kind of job. MegaScenes describes it as a "motion card studio" that turns ordered text cards into a finished MP4 with animated titles, accent shapes and transitions. Her five announcements, in the order she chooses, are the cards. According to MegaScenes, the resulting MP4 is saved in her MegaScenes library. She can get the plugin through the "Add to Claude" link on its marketplace listing.